**`name`, `input` and `id` on a tool use block**

A tool use block, Claude's request for a tool in a Claude API response, exposes three attributes that an application reads. In Python, with the block stored as `tool_request`, `tool_request.name` is the tool to run, `tool_request.input` holds the input for it, and `tool_request.id` identifies the request. Your application does the running by passing the name and input to its own code, such as a `run_tool` function:

```python
tool_output = run_tool(tool_request.name, tool_request.input)
```